**From coordinates to five forecast periods in a Rust MCP tool**

Turning a latitude and longitude into a forecast takes two hops in the Rust weather server of the 2026-07-28 Model Context Protocol (MCP) tutorial. A points lookup returns the address of the forecast, and a follow-up call to that address returns the periods. Only the next 5 are kept, using `.take(5)`. The client receives them twice: as readable text separated by `\n---\n`, and as a structured `Forecast` value, both packed by the helper `dual_channel_result`. The tool doing this is `get_forecast`, whose lookups use the server's `make_nws_request` helper:

```rust
let points_url = format!("{NWS_API_BASE}/points/{latitude},{longitude}");
let Ok(points_data) = make_nws_request::<PointsResponse>(&points_url).await else {
    return Ok(CallToolResult::error(vec![ContentBlock::text(
        "Unable to fetch forecast data for this location.",
    )]));
};

let forecast_url = points_data.properties.forecast;
let Ok(forecast_data) = make_nws_request::<ForecastResponse>(&forecast_url).await else {
    return Ok(CallToolResult::error(vec![ContentBlock::text(
        "Unable to fetch detailed forecast.",
    )]));
};
```